An operations engineer named Wen runs the MCP Inspector's web client on a lab machine. Another service already occupies the usual port, and she also wants to open the interface from a second computer on the lab network.

Two environment variables control where the MCP Inspector web backend listens. `HOST` is the bind host and defaults to `127.0.0.1`. `CLIENT_PORT` is the web UI port and defaults to `6274`. Moving the port takes one variable:

```bash
CLIENT_PORT=7000 mcp-inspector --web
```

A wildcard host, meaning `0.0.0.0`, `::` or any equivalent spelling, needs more than `HOST`. Wen has to opt in explicitly with `DANGEROUSLY_BIND_ALL_INTERFACES`. She must never set that variable together with `DANGEROUSLY_OMIT_AUTH`, which disables the `/api/*` token check, because the backend spawns processes and holds OAuth tokens, and anyone who can reach it can drive it.